Suppose an application wants Claude to write the JSON body of an API response, for instance one reporting that request `req_2abc3def` has an invalid email. The body has to match a defined schema. On Claude Platform, the feature to choose for this job is structured outputs: the developer includes the JSON schema in the request, and Claude's answer takes that format.